A developer runs a tutoring app in which Claude writes notes about each student into a memory store and later answers questions from those notes. She edits the note-writing prompt, reruns her test cases, and sees scores move in ways her edits don't explain.

She is hill-climbing on an eval: running a fixed set of test cases, reading failures, changing the Claude-powered app, and running again. Her flow has a stochastic generation step between the prompt she tunes and the score. The prompt builds the memory store, and the eval scores reads against that store. The build has its own run-to-run variance, and it can be larger than the scoring noise. The same holds when the prompt builds a retrieval index or a synthesized corpus. She should measure build variance before the first round of edits.